**When to recheck the conditions for resuming an SSH session**

The device running Claude Desktop, the SSH host, and the saved session's file all have to keep meeting the conditions for resuming. An administrator should recheck all three when the details say `Claude Code wasn't started, because this session can only continue on Amazon Bedrock.`, which is the longer text of the error `This session can only continue on Amazon Bedrock.` The conditions for resuming are also the thing to review when `/resume` in an SSH remote session ends with the shorter message `Couldn't resume that session.`